**When Anthropic's Privacy Policy clarified integrations and sharing**

Integrating with other applications and sharing content with others are optional features of Anthropic's services, and Anthropic once revised its Privacy Policy to be clearer about how users can use the services, these features included. Anthropic characterized the edits as minor. They were made in the Privacy Policy update that took effect on February 19, 2025.